# Exercise: accept or refuse?

An MCP gateway receives agent identity tokens (JWTs naming an agent) from a self-hosted Claude Managed Agents server that uses single sign-on. The issuer is `https://agents.example.com`, and the gateway's audience is `https://mcp-gateway.example.com`. The gateway has an access rule for one agent, `agent_011CYm1BLqPXpQRk5khsSXrs`, and its rule for closing tickets also depends on the caller. In each case the signature verifies, and everything not mentioned is in order.

1. **`aud` names a different receiver.** Refuse. `aud` must equal this gateway's audience, just as `iss` must equal the issuer URL.
2. **`iat` is in the future.** Refuse. The same answer applies when `exp` is not in the future.
3. **The header's `typ` is something other than `agent+jwt`.** Refuse. A `token_use` other than `agent` fails too.
4. **`agent_id` is an agent that no rule mentions.** Refuse. Any agent's author can request a token for this audience, so only a rule allowing that API ID grants access.
5. **A subagent of the allowed agent calls.** Refuse until the subagent has a rule for its own ID.
6. **The allowed agent asks to close a ticket, with no `actor_sub`.** Refuse, because the rule depends on the caller. The claim can be missing from tokens such as a tool listing's, a subagent call's, and all tokens of a session that the server API key created.
7. **The same call arrives with `actor_sub` and `actor_iss` naming a permitted caller.** Accept. Those claims identify the caller that created the session. They don't show that the caller approved closing this ticket, because the model chooses each call.